Beatriz prototypes a tutoring bot from her terminal. She wants to run it on claude-opus-4-8, give it new system instructions partway through a conversation and look more closely at the output tokens in each response's usage data. Her copy of Anthropic's command-line tool was installed in mid-May 2026.

One release of the `ant` CLI covers all three wishes. Version 1.10.0, dated 2026-05-28, added API support for the claude-opus-4-8 model, for mid-conversation system blocks (system content placed within a conversation) and for the `usage.output_tokens_details` field. A mid-May build such as 1.8.0 or 1.9.0 came before these additions. Beatriz should update to `ant` CLI 1.10.0 or later, remembering that 1.10.0 is newer than 1.9.0, and then read `output_tokens_details` under `usage` for the output token detail.